**The `~~category` placeholder in the Data Analyst plugin**

`~~category` is the placeholder pattern used in the files of the Data Analyst plugin, which lives in Anthropic's knowledge-work-plugins repository on GitHub. Two tildes followed by a category name stand for whatever tool the user connects in that category. The placeholder `~~data warehouse`, for example, might mean Snowflake, BigQuery, or any other warehouse that has an MCP server. Which product the placeholder refers to therefore depends on the user's own connection, not on the wording of the plugin file.